**Q: Minimum config for an Anthropic vault in Terraform?**

One argument is required. The `anthropic_beta_vault` resource in the Anthropic Terraform provider (`anthropics/anthropic`, public beta) needs only `display_name`, a String that gives the vault a human-readable name of 1-255 characters. A vault is the object that stores credentials for agents to use during sessions. Everything else you can set on the resource, namely `betas`, `deletion_protection` and `metadata`, is optional, so this block is enough:

```terraform
resource "anthropic_beta_vault" "example_beta_vault" {
  display_name = "Example vault"
}
```

The name has to fall within that range, so it needs at least 1 character and no more than 255.